**I figured I could group every Claude analytics endpoint by product the same way. Does that hold for artifacts and for chat projects?**

Only for artifacts. In the Claude API's organization analytics, the `/artifacts` endpoint reports four `product` values: `chat`, `claude_code`, `cowork` and `chat_cowork_unified` (Chat and Cowork unified, Cowork's features inside claude.ai chat). These are the surfaces that create artifacts, so `office_agent` does not occur there.

The `/apps/chat/projects` endpoint has no support for the product dimension at all. Putting `product` in `group_by[]` or in `filter[]` on that endpoint gets the request rejected, so a shared query builder needs to leave it out there.